**Q: I've been running our mobile release process for years and want specifics. Which tools in the Runway (runway.team) connector for Claude deal with releases themselves?**

The connector, which gives AI agents access to your Runway instance, includes these four release tools:

```
create_release
delete_release
create_approval
developer_reject_submission
```

Two of them form a pair, since `create_release` and `delete_release` both name a release as their object. The other two, `create_approval` and `developer_reject_submission`, name an approval and a submission. Tools of this kind fit one of the stated uses of the Runway (runway.team) connector for Claude, which is having agents take actions to move releases forward.